**Replacing `global.` with a regional prefix**

`global.` at the start of a Claude model ID on Amazon Bedrock (`bedrock-runtime`) selects the global endpoint, which routes dynamically to regions with available capacity. Replacing it with a regional prefix selects a regional (CRIS) endpoint, which routes through a specific geography. For example, `global.anthropic.claude-opus-4-6-v1` turns into `us.anthropic.claude-opus-4-6-v1`. Two conditions apply to the swap: the model has to take the new prefix, and the request has to go to an AWS region the prefix covers, such as `us-west-2` for `us.`.